The `userProfiles()` service on the Anthropic Java SDK client manages user profiles for the Claude API, a non-beta feature. It offers `create(...)`, `retrieve(id)` and `list()`. The profile id that the service returns is linked to a message by setting `.userProfileId(id)` on `MessageCreateParams`.

```java
client.userProfiles().create(...);
client.userProfiles().retrieve(id);
client.userProfiles().list();

// on MessageCreateParams
.userProfileId(id)
```